A rejected `fallbacks` field doesn't leave an application on Claude Models on Google Cloud (Anthropic managed) without fallback handling. The server-side option is in beta on this platform, the `"default"` form on Claude Sonnet 5.5 included, so code that uses it should have a plan for a rejection. That plan has two parts: remove the field from the request, then let the SDK handle fallbacks through `BetaRefusalFallbackMiddleware`.